A newcomer with little experience and a long-time developer are promised the same welcoming and respectful environment when they take part in the Anthropic SDK for Rust project. Level of experience is one item on a list that also covers age, body size, disability, ethnicity, gender identity and expression, nationality, personal appearance, race, religion, and sexual identity and orientation. The pledge, made to everyone who participates, appears in `CODE_OF_CONDUCT.md`, the Code of Conduct of the anthropics/anthropic-sdk-rust repository on GitHub.